Two developers took turns pushing to the same branch, and the pull request met its two-person requirement although nobody had clicked approve. Their manager, Kofi, wants to know why.

Claude Approvals lets a pull request's author count toward `seats`, the number of accounts that a rule requires. Kofi's rule in `.claude/approvals.yml` also has a `reuse` key that keeps approvals after a push. In that case, authors who counted without approving at an earlier commit can continue to count, and two such authors can meet `seats: 2` on their own.

To prevent that, exclude authors in the rule's verdict and in its overrides:

```yaml
    verdict:
      claude: comments
      seats: [{ count: 2, from: [humans, "!pr/authors"] }]
```

The `from` list names who counts. `humans` includes authors, and the quoted `"!pr/authors"` item takes them away.